**Putting a User into a Claude Enterprise group**

An administrator who wants a User to join an RBAC Group should first consider the group's source type. The value `"scim"` marks a group provisioned by an identity provider, and the Claude API cannot change who belongs to such a group. The request for adding someone is a POST to the path ending in `/members`, the beta operation known as Add RBAC Group Member.

```
POST /v1/organizations/rbac_groups/{rbac_group_id}/members
```